A film producer needs to bring an editor onto a planning document, check who else is already on it, change one person's role, and review the document's overall access setting.

The Zoom Canvas listing on the Claude marketplace says Claude can add collaborators and adjust sharing permissions, and its tool list has two groups for this. The collaborator tools are:

- `canvas_add_file_collaborators`
- `canvas_list_file_collaborators`
- `canvas_modify_file_collaborator_role`

The general access tools are:

- `canvas_get_file_general_access_setting`
- `canvas_modify_file_general_access_setting`

By their names, the first group adds collaborators to a file, lists them and modifies a collaborator's role, which covers the producer's first three tasks. The second group gets and modifies a file's general access setting, which covers the last one. With Zoom Canvas connected, the producer would describe each need to Claude in the conversation.